The `paths:` frontmatter field of Claude Code rules and skills began accepting a YAML list of globs in version 2.1.84 (March 26, 2026). A glob is a file-matching pattern with wildcards, and the list form holds several of them, one per line. The patterns below are illustrative:

```yaml
paths:
  - "src/**/*.ts"
  - "tests/**/*.ts"
```